Web search, code execution, bash and text editor are all Anthropic-defined tools for the Claude API, but they differ in where they run. Web search and code execution are server-executed. Bash and text editor are client-executed: when Claude calls one, the response contains a `tool_use` block, and the developer's own code handles that block locally. In the Go SDK, both groups are declared the same way, wrapped in `anthropic.ToolUnionParam`.